# How to write a user-invoked skill for Claude Code

A user-invoked skill is a slash command defined in a file at `skills/<name>/SKILL.md`. These steps follow the example-command skill from the example-plugin in Anthropic's `anthropics/claude-plugins-official` repository. The settings go in the frontmatter, the YAML block between `---` lines at the top of the file.

1. **Identify the skill.** Set `name` to the skill identifier, which matches the directory name. The file in `skills/example-command/` uses `name: example-command`.

2. **Describe it briefly.** The `description` field holds the short description that /help displays.

3. **Show users what to type.** Put hints for the command's arguments in `argument-hint`, which is shown to the user. The example wraps its required argument in angle brackets and its optional argument in square brackets:

   ```yaml
   argument-hint: <required-arg> [optional-arg]
   ```

4. **Override the model if you want a different one.** The `model` field does this, with values such as "haiku", "sonnet" or "opus". The example-command skill documents the field without setting it.

5. **Refer to the user's input in the body.** Below the frontmatter, the `$ARGUMENTS` placeholder stands for the arguments the user invoked the skill with. The example places it under its own heading:

   ```markdown
   ## Arguments

   The user invoked this with: $ARGUMENTS
   ```